The sales director at an equipment leasing firm counts a result when someone requests a quote. The LinkedIn ad reports show a conversion total that he does not recognize, and he asks the marketing analyst whether the ads are measuring the same thing he is.

That question is the purpose of `linkedin-conversion-tracking-check`, a skill in LinkedIn Ads Skills by PaidSync.ai, a plugin in the Claude marketplace. It checks that LinkedIn conversion tracking counts what the business counts. The check looks at whether the Insight Tag and the Conversions API are set up. It then examines each conversion on four points: whether it is enabled, typed, valued, and attached to the right campaigns.

The analyst can run the check from Campaign Manager exports, or live through the PaidSync connector that is bundled with the plugin.